**I deleted a review case file from our EFS bucket, but an older copy is still there. Is that a bug?**

That is expected. The bucket created by Anthropic's Enterprise Frontier Safeguards (EFS) template has S3 versioning enabled. When a review file (a case, summary, notice or response) expires, gets replaced or is deleted, it remains as a noncurrent version for a further `ReviewExpiryDays`, the template parameter for review file expiry, which defaults to 2555 days. Summaries are the exception: their noncurrent versions last at most 3 days. This retention lets you go back and read earlier versions of a case. If you want a file gone immediately, delete every one of its versions.